**The recommendation from `/vendor-review`**

`/vendor-review`, a skill in the Operations plugin of Anthropic's anthropics/knowledge-work-plugins repository, ends its vendor evaluation with one of three verdicts: Proceed, Negotiate or Pass. The verdict comes with the reasoning behind it. A list of leverage points for negotiation follows, under its own heading in the output template.

```markdown
### Recommendation
[Proceed / Negotiate / Pass] — [Reasoning]

### Negotiation Points
- [Leverage point 1]
- [Leverage point 2]
```